The `zoom-meeting-sdk-react-native` skill records two compatibility limits for the Zoom Meeting SDK for React Native: "Current docs note React Native support up to `0.75.4`; Expo is not supported." The statement reflects the docs that were current when the skill was written. The skill is part of the partner-built Zoom plugin in Anthropic's anthropics/knowledge-work-plugins repository, and it also links a troubleshooting document on version drift at `troubleshooting/version-drift.md`.